Verified review of an MCP connector in the Claude directory differs from the default Community approval in both depth and speed. Community approval follows an automatic scan for policy compliance. Verified review is higher touch and slower, and during it Anthropic's reviewers run a functional test of each tool that the server exposes. An author whose listing is escalated should expect every tool to be tried by a reviewer.